Zero data retention eligibility applies to the beta advisor tool, the feature through which an executor model gets strategic guidance from an advisor model, but it comes with a restriction. Covered Models keep their own rule. When Claude Opus 5.6 or another Covered Model serves as the advisor, 30-day data retention is still required. The only exemption is for an organization that qualifies to use Covered Models with zero data retention. The tool's eligible status does not create that exemption.